A `403 Forbidden` status on a call made with an Admin API key can point to a missing scope. Scopes set what an Enterprise Admin API key, the admin credential of a Claude Enterprise organization, is allowed to do. When the endpoint needs a scope that the key lacks, the call fails, and the error message names the scopes that the endpoint accepts. An Enterprise Admin API key can't be given another scope after it's created, so write down every scope your program needs beforehand.